**`traces.max_content_bytes` in the Anthropic SDK**

`traces.max_content_bytes` changes the content limit of each OpenTelemetry span that the Anthropic SDK emits. Left unset, the limit is 0.75 MB. The matching environment variable is `ANTHROPIC_OPEN_TELEMETRY_TRACES_MAX_CONTENT_BYTES`. TypeScript, Java and PHP name the option `traces.maxContentBytes`, C# uses `Traces.MaxContentBytes`, Go uses `option.WithOpenTelemetryTracesMaxContentBytes()` and Rust uses `Traces::max_content_bytes()`.